A manufacturer's agent writes equipment manuals and is allowed five rounds of review. When the rounds run out, the pipeline grabs the file immediately, and sometimes a newer version turns up afterward.

This follows from how Claude Managed Agents (beta) ends an outcome at its limit. An outcome loops through work and grading, with a separate grader scoring against a rubric, up to `max_iterations` (default 3, maximum 20). When `span.outcome_evaluation_end` reports the result `max_iterations_reached`, no further grader cycles run. The agent may still run one final revision, and then the session goes `idle`.

The pipeline should therefore wait for the session to become `idle` before fetching the manual. Because grading has stopped, any last revision has no grader verdict of its own, which the manufacturer can note when routing the manual to a human reviewer.